**Client-side token bookkeeping that breaks cached prefixes**

An agent harness subtracts each response's tokens from a running figure and sends the new figure with the next call, and its cached prompt prefixes stop being reused. The changing number invalidates any cache prefix that includes it. The bookkeeping is also unnecessary for loops that resend uncompacted history, because the Claude Messages API tracks a countdown server-side, through a per-request marker that does not itself match across requests. The fix is to stop mutating `task_budget.remaining`: choose the task budget once at the start and leave pacing to the model, such as Claude Sonnet 5.6. Task budgets are in beta (`task-budgets-2026-03-13`).